Instruction following on Claude Fable 5 has improved to the point that a brief instruction can steer most behaviors. A prompt does not have to name every behavior it is meant to change. Verbosity is one example: a short instruction about brevity works as well as a list that spells out each wordy pattern, such as lengthy root-cause explanations or heavily structured PR descriptions.